The Frontier Deployed Engineer Residency is a program in Anthropic's Claude Frontier Academy intended for hands-on software engineers. Anthropic lists three qualities it looks for in them: strong fundamentals, a record of building with LLMs (large language models), and experience helping others adopt AI. As with every Academy program, participants join by nomination.